Once a member has connected a work or school account, the device and network they are using at the moment are not what Microsoft Entra sees. Later requests come from Claude's servers, and Anthropic's testing found that Entra treats them as originating from Anthropic's outbound IP addresses, under the member's identity and with the device recorded when they connected. Only the connection step is judged against the member's own sign-in. This is how Conditional Access policies are evaluated for Claude's Microsoft 365 connector.